**Plausible wrong answers and unchecked work**

People often skip verifying what an AI assistant like Claude tells them, since invented answers now turn up less frequently than they used to. When one does appear, it tends to resemble a correct answer so closely that nothing about it stands out, and it is difficult to predict in advance. These invented but believable answers are known as hallucinations, and their resemblance to the truth is what makes them difficult to detect.